**Q: Our formatter swaps single quotes for double quotes on everything. I assume that wipes out Claude Code's credit in the contribution metrics?**

It doesn't. PR attribution in Claude Code's contribution metrics (public beta, Claude for Teams and Claude for Enterprise) normalizes lines when it matches a merged pull request's added lines against Claude Code sessions. Two lines still match when the only differences are quote style, extra whitespace, or letter case, so a formatter that changes quotes leaves the attribution intact.

Substantial human edits are treated differently. Once developers rewrite a line by more than 20%, that line is no longer attributed to Claude Code.